Section 8.4.1, Definition of Unanticipated Problems (UP), of the clinical protocol template in Anthropic's clinical-trial-protocol skill says that UP reporting applies to non-exempt human subjects research conducted or supported by HHS, the Department of Health and Human Services. An incident, experience or outcome that meets the UP definition generally warrants consideration of changes to the protocol or consent, in order to protect the safety, welfare or rights of participants or others. Other UPs may warrant corrective actions at a specific study site.